Which project the grant sits on matters when a team on Claude Models on Google Cloud (Anthropic managed) prepares a customer-owned Google Cloud Storage bucket for Enterprise Frontier Safeguards (beta). Getting the setup file and connecting the bucket fall to an Organization Admin in the Claude Console. On this platform, look at the Google Cloud project whose organization will use the bucket, and find a person there who holds `roles/claude.admin`.